**I'd like Claude Desktop to pass through our bastion without anyone running sessions on it. How do I mark it as jump-only in the allowlist?**

You can't. An entry in `sshHostAllowlist`, the Claude Code managed settings key that limits Claude Desktop's SSH sessions to approved hosts, can't be limited to jump-host use. The jump hosts that Desktop checks have to match a pattern in the list, and once a host such as `bastion.example.com` is listed, users can also start a Claude Code session on it.

List only jump hosts on which you would also let users run sessions. This guidance is for users who sign in to Claude Desktop with a Claude account.